**Q: What does totalVI actually do for CITE-seq data?**

totalVI models both CITE-seq modalities jointly: the RNA (scRNA-seq transcriptome) and the surface proteins (antibody-derived tags, or ADT). The totalVI reference in the scvi-tools skill of Anthropic's Bio-Research plugin, `citeseq_totalvi.md`, gives four purposes for this joint modeling:

- It integrates data across batches.
- It denoises the protein signal.
- It learns a joint latent representation of the two modalities.
- It enables cross-modal imputation.

In that reference's workflow, the joint representation comes from `model.get_latent_representation()` on a trained model, and the denoised protein values come from `model.get_normalized_expression()`.